Reading a session log, a developer wonders why a staking export and a wallet list went to different GraphQL queries. The `tres-report-create` skill in the TRES Finance plugin for Claude Code explains it: an export is triggered by calling the query that matches the report's `entitiesType`, its catalog category.

| entitiesType | Query |
|---|---|
| LEDGER | `transaction` |
| ASSETS, BALANCE, HISTORICAL_BALANCE | `organizationBalance` |
| ACCOUNTS, GENERAL | `internalAccount` |
| STAKING_DATA | `stakingYieldRecord` |
| AUDIT_LOG | `auditLog` |
| LOGIN_HISTORY | `loginHistoryExport` |

The staking export therefore used `stakingYieldRecord`, and the wallet list, an ACCOUNTS report, used `internalAccount`. The skill runs each query with the `execute` tool of the `tres-mcp` MCP server, validating it first with `validate_query` if unsure. One report departs from the table: Cost Basis Inventory is a BALANCE report but is triggered through `transaction`.